Orders at an online print shop come through a Claude assistant, and the finish field reaches the backend as free text: "shiny", "gloss finish", "photo-style". The developer maintains a growing lookup table to translate them and has marked every field mandatory.

Three practices for a tool's `input_schema` (the JSON Schema of its inputs) in the Claude API apply. Each property gets a description. A parameter with a fixed set of values uses `enum`. Only the parameters that are truly needed go in `required`, and the rest are optional with defaults.

```json
"input_schema": {
  "type": "object",
  "properties": {
    "quantity": {"type": "string", "description": "Number of prints"},
    "finish": {
      "type": "string",
      "enum": ["matte", "gloss"],
      "description": "Paper finish; matte if omitted"
    }
  },
  "required": ["quantity"]
}
```

The shop's handler falls back to matte when `finish` is absent.